Thinking is retained by the turn and tool history by the use, so a Claude API request that clears both states two separate retention limits. In the Python example for `claude-opus-5-6`, thinking blocks stay for 2 assistant turns and 5 tool use/result pairs stay after clearing. Each limit is the `keep` of its own strategy object. The thinking object, `clear_thinking_20251015`, has to precede `clear_tool_uses_20250919` in `context_management["edits"]`, and the context editing beta header is required.

```python
client = anthropic.Anthropic()

thinking_edit = {
    "type": "clear_thinking_20251015",
    "keep": {"type": "thinking_turns", "value": 2},
}
tool_edit = {
    "type": "clear_tool_uses_20250919",
    "keep": {"type": "tool_uses", "value": 5},
}

response = client.beta.messages.create(
    model="claude-opus-5-6",
    max_tokens=16000,
    messages=[{"role": "user", "content": "Hello"}],
    betas=["context-management-2025-06-27"],
    context_management={"edits": [thinking_edit, tool_edit]},
)
```